Before connecting a Claude Managed Agent to Linear issues, a developer needs admin rights on a Linear workspace and a public HTTPS tunnel, ngrok being one option. On the Anthropic side, either running `ant auth login` once or holding an API key from platform.claude.com is enough. The tooling is Bun, `@anthropic-ai/sdk` ≥ 1.0.0, and the `ant` CLI 2.0 or later, available through `brew install anthropics/tap/ant`. These are the requirements of the Linear × Claude Managed Agents quickstart in the claude-quickstarts repository.